Before a reorganization, an IT administrator at a city utility wants a nightly backup job that finds every flow in Zoom Contact Center and saves a copy of each. He needs to know which read permissions let the job both discover and export them.

The Zoom plugin in Anthropic's knowledge-work-plugins GitHub repository answers this in `skills/oauth/references/granular-scopes.md`, a table of Zoom API endpoints and their granular OAuth scopes, the permission strings each requires. In the Flows group, `contact_center:read:flow:admin` covers four endpoints: getting a flow, exporting a flow, listing a flow's entry points and listing entry points. Listing the flows themselves is not among them. That endpoint has its own scope:

```
contact_center:read:list_flows:admin
```

His job uses `list_flows` to find the flows and the `flow` read scope to export each one, so it requests both.